"Let's accept now and reorganize next sprint," suggests a developer at an event-planning assistant whose traffic all runs through the Default Workspace. None of its customers has been approved by Anthropic yet.

That order is backwards. Accepting the Platform Zero Data Retention terms in the Verification Portal turns on zero data retention (ZDR) access to the models they cover in every workspace that lacks 30-day retention, and the Default Workspace is included. End customers that Anthropic hasn't approved would get ZDR there. The team should first create two workspaces, one with ZDR for approved end customers and one with 30-day retention for all others, and route unapproved customers to the second. Only then should the admin accept. The one exception is a vendor that uses only a model for which Anthropic gave a later date.